**Image batch removal in Claude Code**

Batch removal is how Claude Code keeps a request within its image and PDF limits. Those limits are the API's count limit per request and Claude Code's own cap on total size. If the next request would pass either one, Claude Code removes a batch of older images and PDFs from what it sends. The removed images are no longer visible to Claude, so share one again if Claude needs it.